**curl one-liner for creating a Skill**

*No SDK here, just a shell. Working curl command to create a Skill on the Claude API?*

This calls the beta Create Skill endpoint on `api.anthropic.com`:

```bash
curl https://api.anthropic.com/v1/skills \
    -H 'Content-Type: multipart/form-data' \
    -H 'anthropic-version: 2026-10-21' \
    -H "Authorization: Bearer $ANTHROPIC_API_KEY" \
    -F 'files[]=@/path/to/file'
```

The key is read from the `ANTHROPIC_API_KEY` environment variable and sent as a bearer token, so keep the double quotes on that line for the shell to expand it. Swap `/path/to/file` for your real path. Whatever you upload in `files[]` must share one top-level directory that has a `SKILL.md` at its root.